**Glossary: six terms for using Agent Skills through the Claude Messages API**

*Agent Skill.* An organized folder of instructions, scripts and resources that extends what Claude can do. A request lists Skills under `skills` in its `container` parameter and must include the code execution tool in `tools`, for example `{"type": "code_execution_20250825", "name": "code_execution"}`.

*Response `container` object.* The part of a Messages API response that describes the code execution container where the Skills ran. It holds the container's `id` and an `expires_at` timestamp.

*Container ID.* The value a Python SDK caller reads as `response.container.id`. It is the link between one Skills request and the next. Put it in the `id` field of the following request's `container`, beside `skills`. The same placement serves an ordinary follow-up message and the resumption of a paused turn.

*`pause_turn`.* A value of `stop_reason`. A Skill's work might span several requests, and this value says that the API paused such a long-running operation. Send the response back as-is in a later request and Claude continues its turn. That later request also needs the container ID; if the ID is missing, files produced earlier in the turn are lost.

*`file_id`.* The identifier for a document that a Skill created, whether an Excel workbook, a PowerPoint deck, a PDF or a Word file. It appears inside code-execution tool result blocks in the response. Downloading the content requires the Files API.

*Container upload block.* The way to point a request at an input file. A developer who wants a Skill to work on an existing document uploads it through the Files API first, then references it in the Messages API request with this block.